A finance team at a distributor has built a small tool that works well for six people, and the IT director wonders who should turn it into something the whole company can rely on. World Wide Technology (WWT), a global technology solutions provider, gave that job to engineers who already worked with Claude. Anthropic's case study on WWT reports that the same engineers who moved to agentic coding with Claude in February 2026 are the ones who harden business teams' prototypes for company-wide use. Agentic coding means Claude carries a coding task through many steps instead of suggesting code one line at a time. At WWT, business teams prototype the tools they need in Claude, and IT takes the ones that prove themselves and hardens them into enterprise applications. Because of that engineering step, a tool that starts with one team can reach everyone who needs it.